**Q: Every settings getter on Zoom's Windows `IZoomVideoSDK` starts with lowercase "get", doesn't it? Including the one for testing audio devices?**

Four of the five do, but the audio device test accessor is the exception. In the Zoom plugin's Windows API reference in anthropics/knowledge-work-plugins, `GetAudioDeviceTestHelper()` is spelled with a capital G. Its return type also orders the words differently from the method name: `IZoomVideoSDKTestAudioDeviceHelper*`. These are all five settings accessors on `IZoomVideoSDK`, the Zoom Video SDK's main interface:

```cpp
virtual IZoomVideoSDKAudioSettingHelper* getAudioSettingHelper() = 0;
virtual IZoomVideoSDKVideoSettingHelper* getVideoSettingHelper() = 0;
virtual IZoomVideoSDKShareSettingHelper* getShareSettingHelper() = 0;
virtual IZoomVideoSDKTestAudioDeviceHelper* GetAudioDeviceTestHelper() = 0;
virtual IZoomVideoSDKNetworkConnectionHelper* getNetworkConnectionHelper() = 0;
```

The lowercase ones are `getAudioSettingHelper()`, `getVideoSettingHelper()`, `getShareSettingHelper()` and `getNetworkConnectionHelper()`.